`ElicitResult` is the schema for the outcome of an elicitation in the Model Context Protocol (MCP). It previously allowed only primitive types, and SEP-1330 (created 2025-08-11) extended it so multi-select answers can come back as string arrays. `action` is `"accept"`, `"decline"` or `"cancel"`, and the optional `content` maps keys to values.

```typescript
export interface ElicitResult extends Result {
  action: "accept" | "decline" | "cancel";
  content?: { [key: string]: string | number | boolean | string[] }; // string[] is new
}
```

This TypeScript interface comes from a Final proposal kept as a historical record, and the current MCP specification overrides it.